An engineer on a bike-sharing service wants his cluster to authenticate to Anthropic without a hand-copied token. He has registered the cluster's OIDC issuer and now faces a form asking for subject, audience and scope.

The form creates a Workload Identity Federation rule, which the Helm chart for MCP tunnels on Claude Platform (research preview) uses for programmatic access. The chart's setup component exchanges its projected ServiceAccount token through this rule. For release name `mcp-tunnel` in namespace `mcp-tunnel`, the ServiceAccount is `mcp-tunnel-setup`, and the values are:

| Field | Value |
| --- | --- |
| Subject | `system:serviceaccount:mcp-tunnel:mcp-tunnel-setup` |
| Audience | `api.anthropic.com` |
| Scope | `workspace:manage_tunnels` |

The audience has no scheme, matching the chart's default. He should note the rule's ID (`fdrl_...`), which goes into `api.wif.federationRuleId` in `values.yaml`.